A sector specialist covering consumer electronics is tired of spreadsheets that show sales as a single line. She needs to see which products and which regions drive the total, and asks how much detail she can expect. Task 2 (Financial Modeling) of the initiating-coverage skill in Anthropic's financial-services repository sets row counts for this.

The Revenue Model tab of its Excel model has a product breakdown of 20-30 rows plus a geography breakdown of 15-20 rows, and the skill requires both. The Income Statement tab is a full P&L (profit and loss statement) with 40-50 line items, covering 3-5 historical years and 5 projected years.

The skill tells Claude not to create simplified or abbreviated versions. If she opens the delivered `.xlsx` file and finds ten product rows or no geography rows, it does not meet the specification.